# Troubleshooting: incomplete member lists from List RBAC Group Members

These entries cover the Claude API's beta endpoint `GET /v1/organizations/rbac_groups/{rbac_group_id}/members`, which lists the members of an RBAC Group.

**The organization is not on Claude Enterprise.**
Check this first. The RBAC Groups API, this endpoint included, is available to Claude Enterprise organizations and to no others.

**Exactly 20 members come back from a larger group.**
Results arrive in pages, and 20 is the page size when the `limit` query parameter is omitted. Set `limit` to a number between 1 and 1000, and request further pages when they exist.

**A `limit` of 5000 was planned to get everything at once.**
The maximum is 1000 items per page and the minimum is 1. Groups with more than 1000 members need several requests.

**The second request uses `page=2`.**
`page` does not take a page number. It is an optional string whose value is the `next_page` token from the response you just received, for example `eyJjdXJzb3IiOiAicmJhY19ncm91cF8wMSJ9`. Copy the token into `page` on the subsequent call to retrieve the next batch.

**The parser assumes `next_page` is always a string.**
Its type is string or null, so the code has to handle both.

**It is unclear when to stop requesting pages.**
Read `has_more`, the boolean that says whether additional results remain in the requested page direction. A sample 200 response pairs `"has_more": false` with a non-null `next_page` token, so the presence of a token does not by itself show that more members are waiting.